**Several admins have been enabling EFS and attaching keys across our workspaces. Who can tell me where Access Transparency ended up active?**

Your Anthropic account team can; ask them which of your organizations and workspaces have it. Access Transparency records Anthropic personnel access to the data it covers, and it can't be turned off once on. With Enterprise Frontier Safeguards (EFS, in beta) on Claude Platform on AWS, it's enabled per workspace whenever someone turns on EFS for that workspace or attaches a customer-managed key to it, so the activity you describe is what switches it on. If your company offers EFS to its customers, different rules apply in the organization that carries their traffic.